A freelancer builds a bookkeeping assistant on Claude Managed Agents. It reads invoices from several outside services, and she has been pasting each access token into the agent's prompt because she sees nowhere else to put it.

Vaults are the place meant for those secrets. A vault is a container for credentials that Anthropic manages on the developer's behalf, and a credential is one individual secret kept inside a vault. She first creates the container with `POST /v1/vaults`, then stores each secret as its own credential with `POST /v1/vaults/{vault_id}/credentials`. In the Python SDK, the matching methods are `client.beta.vaults.create` and `client.beta.vaults.credentials.create`.

Managed Agents is in beta, so raw HTTP calls need the header `anthropic-beta: managed-agents-2026-04-01`. The SDK adds that header automatically for vault calls.